**We let users drag a "think harder" slider during a chat. Does that wreck the reasoning from previous turns?**

*The slider changes effort in `output_config`, and sometimes we adjust the `thinking` settings too. It feels as if thinking blocks must be tied to the configuration that made them.*

That intuition doesn't match how the Claude API checks them. Preserved thinking verifies a replayed thinking block with a prefix check, a comparison of the conversation that came before the block. Neither `output_config` (effort included) nor the `thinking` configuration itself is part of that compared prefix today. A user can move the slider between any two turns, and the change does not invalidate earlier thinking blocks. If thinking is dropped after a slider move, look for a history edit that happened alongside it.